Lucía runs a help-desk chatbot that she wrote in TypeScript. Once, after Claude declined a question, the user saw a blank line, and the declined question was sent again with the user's next message because it was still in the history.

The Messages API marks this case with a `stop_reason` of `refusal`, meaning that Claude declined to answer. The TypeScript client in the Model Context Protocol (MCP) tutorial "Build an MCP client" (docs version 2026-07-28) tells the user so and removes the query from the conversation. It saves `const historyLength = this.messages.length;` before adding the query, then rolls back to that length:

```typescript
if (response.stop_reason === "refusal") {
  // Drop the refused query so a follow-up doesn't send it again.
  this.messages.length = historyLength;
  finalText.push("[The model declined to answer; the query is not kept in history]");
  break;
}
```

This check runs first, before the response's text blocks are collected for display.